Using Claude's bash or text editor tool apart from computer use became possible on February 24, 2025, when both were decoupled from the computer use system prompt. The versions that do this are `bash_20250124` and `text_editor_20250124`; they behave like the previous ones, and neither needs a beta header. New computer use commands such as `scroll`, `wait`, `triple_click`, `hold_key`, `left_mouse_down` and `left_mouse_up` arrived in `computer_20250124`, for which the `computer-use-2025-01-24` beta header is required.